**`prefix_mismatch_behavior`**

`prefix_mismatch_behavior` is a Claude API setting that picks the result when a thinking block fails the prefix check, the test that content before the block is unchanged. Left unset, the result depends on the model. Java and PHP SDKs name it `prefixMismatchBehavior`; C# and Go SDKs name it `PrefixMismatchBehavior`. It needs the beta header `thinking-binding-controls-2026-08-01`. In Python:

```python
client = anthropic.Anthropic()

response = client.beta.messages.create(
    model="claude-opus-5-6",
    max_tokens=16000,
    thinking={
        "type": "adaptive",
        "block_binding": {"prefix_mismatch_behavior": "drop_block"},
    },
    messages=[{"role": "user", "content": "What is the greatest common divisor of 1071 and 462?"}],
    betas=["thinking-binding-controls-2026-08-01"],
)
```